To locate the fault in a self-hosted Claude Managed Agents server on Docker Compose that reports it isn't ready, read the readiness response itself. It lists checks, and the check marked `failed` names the broken part: `upstream` for a Claude API key that was refused, or `database` for a login or connection problem with the database. This reading applies when the readiness check answers `not_ready`.